`client.beta.messages.batches.create` is the Python SDK method for requesting extended output (beta) on the Message Batches API. It takes the header name in `betas`, and both request types are imported from `anthropic.types.beta` modules. This example asks Claude Opus 5.5 for up to 300,000 tokens:

```python
from anthropic.types.beta.message_create_params import MessageCreateParamsNonStreaming
from anthropic.types.beta.messages.batch_create_params import Request

client = anthropic.Anthropic()

message_batch = client.beta.messages.batches.create(
    betas=["output-300k-2026-03-24"],
    requests=[
        Request(
            custom_id="long-form-request",
            params=MessageCreateParamsNonStreaming(
                model="claude-opus-5-5",
                max_tokens=300_000,
                messages=[
                    {
                        "role": "user",
                        "content": "Write a comprehensive technical guide to building distributed systems.",
                    }
                ],
            ),
        ),
    ],
)

print(message_batch)
```